**The small key beside a mod's button in the Claude Code Desktop app**

A small key drawn next to a button's label in the Claude Code Desktop app is that button's `hotkey`, the single key a mod assigns to press it. If the `Button` has children, the key sits beside them instead. Switching between the bracketed default and `plain: true` makes no difference to this display. The same button in the VS Code extension appears as its label, with a hotkey that has no effect.